Before each release of a public library's reading-recommendation chatbot, the developer runs a homemade checklist with one question: did the model change? If not, she skips retesting the request fields. Now she is about to change only the Claude API version.

Her checklist misses one of two routes. Anthropic occasionally deprecates a request parameter when it no longer applies to current models. After that, a new model can reject the parameter, and a new API version can remove it for every model. Both happened to `temperature`, `top_p` and `top_k`. Claude 4.7 and later models and Claude Mythos Preview return a 400 error for non-default values on API versions before `2026-10-21`, and version `2026-10-21` removed the parameters outright, also with a 400 error. She adds a second question about the API version, omits the three parameters, and moves that guidance into prompting, which is Anthropic's recommended replacement.